Wei builds Model Context Protocol (MCP) tools for a recipe platform and has been prefixing tool descriptions with labels such as "untrusted output". He would like to suggest a proper field for this and needs to know which community group designs such labels.

The tool annotation model itself belongs to the Tool Annotations IG (Interest Group). Annotation design is out of scope for the MCP Security Interest Group, which provides security requirements as input. Wei's suggestion for a new field therefore goes to the Tool Annotations IG. His idea also touches trust and sensitivity annotations, the subject of the proposal [SEP-1913](https://github.com/modelcontextprotocol/modelcontextprotocol/pull/1913), and those span both groups. He can read that proposal first and raise the security side in the `#security-ig` channel on the MCP Contributors Discord.